# Decision guide: where to take a question about Claude for Government Web records

Claude for Government Web, the browser app, is retired, and agencies now use Claude Desktop connected to Claude for Government. Questions about the old app's data go to different places depending on what is being asked.

**A legal hold or records request covers the web app.** Contact your Anthropic representative.

**Someone wants to know how long the agency's web app data is kept.** This also goes to the Anthropic representative, as does anything specific to your agency's agreement.

**A manager asks you, as administrator, to pull a user's web app conversations.** You cannot do it. Administrators have no export for users' web app conversations. The user signs in with their work account and imports their own through the Claude for Government Web import, which they run once their Claude Desktop is up to date.

**A user wants their old conversations and projects back.** Point them to the same import. You can remind users by turning on the **Show the Claude for Government Web import banner** switch on the admin portal's **Config** page.

**People suspect an outage.** Check status.claude.com, where service status is listed under Claude for Government.

**The question has nothing to do with the move.** Single sign-on, SCIM, seats, usage limits, settings, and connectors are covered in the Claude for Government administrator guide. Security and compliance reviewers begin with Security and data handling.

Two of these cases are easy to confuse. Recovering one's own work is a user's task, done through the import, while a formal hold or records request is taken to the Anthropic representative.